Something odd happened during a long agent run at a genealogy service, and the developer wants a plain listing of every step. The first attempt is a hand-written loop that tries to fetch one page after another.

The Go SDK already pages through the events of a Managed Agents session. `client.Beta.Sessions.Events.ListAutoPaging`, part of the beta API, returns an iterator that requests more pages by itself, so the program needs no paging logic.

```go
iter := client.Beta.Sessions.Events.ListAutoPaging(ctx, session.ID, anthropic.BetaSessionEventListParams{})
for iter.Next() {
    event := iter.Current()
    fmt.Printf("%s: %s\n", event.Type, event.ID)
}
if err := iter.Err(); err != nil {
    panic(err)
}
```

`iter.Next()` advances, `iter.Current()` yields the event, and each printed line shows the event's type and ID. The call itself returns only the iterator. Any failure is reported by `iter.Err()` once the loop has ended, which is why the final check belongs in the program.